The `app_request` scopes are granular OAuth scopes for app requests in the Zoom Marketplace App API. The Zoom plugin in Anthropic's knowledge-work-plugins repository lists `marketplace:read:app_request:admin` for Get an app's user requests, `marketplace:update:app_request:admin` for Update app's request status, and `marketplace:write:app_request:admin` for Add app allow requests for users. Two related endpoints use other names: Update app pre approval setting takes `marketplace:write:app_pre_approve:admin`, and Get a user's app requests takes `marketplace:read:list_user_app_requests` or `marketplace:read:list_user_app_requests:admin`.